A production planner is setting up the shop map and asks whether the sign-off name will be filled in from her login. Under the floor layout contract in Anthropic's claude-for-manufacturing plugin, it will not. The required `Confirmed by` header line holds the name or role the person typed, plus the date, and it is never taken from the account.

```
- **Confirmed by:** plant manager, 2026-11-10
```

The contract's rule is "No value, no save": if she types nothing, the layout is not saved. The setup turn of `daily-production-report` writes the layout only after she has confirmed the machine matches and typed that name or role. If a stored section lacks `Confirmed by`, every row is treated as `proposed`, and the view draws outlines only and says the layout needs confirming.